**Q: I don't own a 3D printer, so Claude 3D Builds is useless to me, right?**

No, a printer isn't required. Claude 3D Builds, in beta on Pro, Max, and Ultra plans, can export models for 3D printing, but Claude can also help you build a design from other materials, and that help includes printable templates. Say how you plan to make the object when you ask. One example request: "Use 3D Builds to design a low bookshelf that fits under my window, 48 inches wide and 28 inches tall. I have a saw and a drill. Include a shopping list and assembly steps."